When a Claude API conversation that uses thinking stops matching its cache, check two possible causes. Compare the thinking settings between requests, because the cache keeps matching only while they are unchanged. Then see whether earlier reasoning was removed with thinking block clearing, since misses begin at the first block that was cleared. Either one means losing prompt caching's cache read rate on the affected earlier content.